Before a Messages API request with `mcp_servers` goes out, it needs a beta header, the opt-in that opens experimental features ahead of the standard API. The `mcp_servers` field belongs to Claude's MCP connector, which reaches remote Model Context Protocol (MCP) servers. On the Claude API, and on Claude Models on Google Cloud (Anthropic managed), a single header out of three choices meets the requirement: `mcp-client-2025-11-20`, `mcp-client-2026-09-15` or `mcp-client-2026-11-21`.